A document keyed twice in Zoho Books exists as two documents. To catch it, Anthropic's Small Business plugin compares invoices with invoices and expenses with expenses. Dates must fall within 5 calendar days, each `total` must agree within 0.01 in the base currency, and `vendor_name` (expenses) or `customer_name` (invoices) must match. Both must be unpaid, or one paid inside the window. Recurring documents commonly trip the test falsely, so a set `recurring_invoice_id` or `recurring_expense_id` is displayed for the owner to see why. This check, shared with Xero, is Step 4 of the month-end-prep skill.